The AWS config file is a region source for some of the beta SDK clients for Claude Platform on AWS. TypeScript and Rust consult it after the environment variables `AWS_REGION` and `AWS_DEFAULT_REGION`, when no region option was passed. Java reaches it another way. The Java SDK reads the environment only when you call `AwsBackend.fromEnv()`, and that call relies on the default AWS Region provider chain, which checks the AWS config file and EC2 instance metadata as well.